**Can someone decode `- ./gcp-key.json:/etc/cma-server/gcp-key.json:ro` for me? I was told to add it for self-hosted Claude Managed Agents on Docker Compose.**

That line mounts a credential file into the server container. It goes in the `x-server-mounts` list in `docker-compose.yml`.

The part before the first colon, `./gcp-key.json`, is the file on your host, which you place beside `docker-compose.yml`. The path after the first colon, `/etc/cma-server/gcp-key.json`, is where the file appears inside the container.

The container path is the one to give the server. Use it as the variable's value in `.env`, or as the value of the setting that names the file. If you use a variable, also add its name to the `environment:` list of the `cma-server` service. Finish with `docker compose up -d`, and add the mount again after an upgrade, which replaces `docker-compose.yml`.